A developer who sends several related requests to the Claude API and wants state to carry from one to the next should keep using one code execution container. When many operations resemble each other, such as looking up 20 records, they are best run together in one code execution where the work allows it. These two habits, reusing containers and batching operations, are how to optimize programmatic tool calling, where Claude calls tools from code that it writes.